The Claude for M365 taskpane, served at `https://pivot.claude.ai`, exports telemetry from each user's browser. It posts directly to the custom OpenTelemetry collector endpoint that an administrator configured. Since the request starts at that origin and goes to the collector's endpoint, every export is a cross-origin request, and the endpoint must support CORS (cross-origin resource sharing).